`client.beta.memory_stores.create` is the Python SDK method that creates a memory store in Claude Managed Agents, a public beta collection of text documents that persists across sessions. The returned object's `id` is a `memstore_...` ID.

```python
store = client.beta.memory_stores.create(
    name="User Preferences",
    description="Per-user preferences and project context.",
)
print(store.id)  # memstore_01Hx...
```

TypeScript spells the same operation `client.beta.memoryStores.create({...})`, while Go uses `client.Beta.MemoryStores.New(ctx, ...)`.